**My understanding is the Claude Tag API is basically just an on/off switch for Claude in Slack channels. Is that all it's for?**

That is one use, but Anthropic describes three for the beta Claude Tag API, which is available to Claude Enterprise. The first is turning Claude on channel by channel from an approval workflow, so that enablement follows your own approval process. The second is keeping your Claude Tag configuration in version control. The third is auditing what applies in every Slack channel, and that audit includes where each setting comes from. Switching Claude on is therefore only part of it; the API also covers storing the configuration as versioned code and inspecting the settings in effect.